**Decision guide: when content-strategy is the right skill in the Small Business plugin**

Anthropic's Small Business plugin, from the GitHub repository anthropics/knowledge-work-plugins, includes a content-strategy skill whose output is a sales brief. The cases below show what the skill covers and where its work ends.

**The owner asks for a sales brief.** The skill instructs Claude to run it and hand back the brief. Its wording on direct invocation is short: "Don't route them anywhere else."

**The owner wants to know what to push, what to offer and what to hold.** Those three questions are the whole scope of the brief, which the skill describes as strategic output only.

**The owner wants a calendar or finished assets.** The brief contains neither. Calendars and assets live in the `social-content-engine` skill.

**The owner has a CSV of sales and has not connected Shopify or Stripe.** The brief is still available. Shopify and Stripe were added as data sources, but the skill keeps its sales-CSV path, and that path produces the same brief.

**Someone is tempted to reason from what usually sells in a product category.** The skill rules this out. Its brief is built from actual sales data, never from category assumptions, and it names specific products alongside specific numbers.

The plugin's README adds a caution that covers every skill in it: the plugin does not provide financial, tax, legal or HR advice, and all outputs should be reviewed by the owner, and where appropriate a qualified professional, before use.